Having added a tunnel route for her authorization server, Priya, who builds a grant-tracking tool for a research foundation, wonders which settings still point at the old address and how she'll know the login fix worked.

In a Claude Enterprise MCP tunnel, the next step is the Tunnel OAuth configuration, which she sets together with an Owner (an Owner or Primary Owner of the organization). The new route has a tunnel hostname. That hostname goes in **Token endpoint**, and in **Registration endpoint** if one is used. Members must then connect again.

For proof, she watches the tunnel proxy's log while a colleague signs in. Two things should show up there: the token request arriving at the proxy, and the authorization server answering it.